A developer let Claude Code tune a grocery-substitution agent overnight and woke to find no change adopted. Nothing is necessarily broken. A search like the Claude API skill's `/claude-api hillclimb` does not always find a solid saving. Anthropic measured two such searches on tau2-bench retail, both on earlier models. The search that began from the lower-cost model at its default effort kept nothing. The other began from Claude Opus 5 and arrived at Claude Sonnet 5 at `low` effort, 61% cheaper and within 2 points. Even that success was thin: the pass rate held inside the band fixed beforehand by only a fraction of a task, and it finished below the stricter floor that the search applied to its own verdicts. The developer should treat an empty result as a possible outcome and a narrow win with caution.